# Timeline of a Resumed Session in the Clinical Trial Protocol Skill

This illustration follows a user of the clinical-trial-protocol-skill (anthropics/life-sciences repository) who selects Full Protocol mode after Steps 0 and 1 were finished earlier. The skill writes trial protocols for devices or drugs through six ordered steps, each driven by an instruction file called a subskill.

**Steps 0 and 1.** These map to `references/00-initialize-intervention.md` and `references/01-research-protocols.md`. Because the metadata marks both as done, each is skipped with a message of the form "✓ Step [X] already complete".

**Step 2.** `references/02-protocol-foundation.md` covers sections 1-6. Progress is reported in the form "Progress: [X/6] steps complete", together with an estimated remaining time.

**Step 3.** `references/03-protocol-intervention.md` handles sections 7-8.

**Step 4.** `references/04-protocol-operations.md` handles sections 9-12.

**The pause.** The workflow halts for the Protocol Completion Menu, which Claude is told to display exactly, with no improvised options, and then to wait. Design, sample size, primary endpoint and duration appear, followed by `waypoints/02_protocol_draft.md` and its size. The user may (1) review the protocol in an artifact while the skill pauses for the section files to be opened, (2) concatenate the final protocol, or (3) exit and review later, with sections saved and Step 5 available anytime. This user picks 2.

**Step 5.** `references/05-concatenate-protocol.md` performs the final concatenation.

**Final Summary.** The closing message gives the intervention's name, type (device or drug) and indication; the design, sample size, endpoints and duration; the completed steps; the final file's location; and the waypoint files, meaning the saved results of the steps. It carries disclaimers that an FDA Pre-Sub (Pre-Submission meeting), biostatistician review and IRB approval are required.